**Stopping the line break that `Ctrl+J` inserts in Claude Code's VS Code prompt box**

Pressing `Ctrl+J` while typing a prompt in the Claude Code VS Code extension adds a new line. With extension version 2.1.309 or later, you can turn that behavior off in two steps: unbind the key, then open the Command Palette and run **Developer: Reload Window**. The key is unbound in Claude Code's `keybindings.json` file. Its location is `~/.claude/keybindings.json`, unless you set `CLAUDE_CONFIG_DIR`, in which case the file lives in the directory that the variable points to.